Anthropic's article "Reducing cost and improving performance with Claude Platform" says that effort, the setting for how hard Claude works, can be miscalibrated in either direction. Set too high, it can cause over-thinking: Claude deliberates longer than the task warrants, which adds cost and latency and can degrade answer quality, since deliberation only helps while there is still evidence to find. Set too low, Claude stops before it has enough evidence, makes fewer tool calls, and skips the check it would normally run on its own. The resulting answer looks finished but is built on partial information.